Anthropic's guide "How and when to use subagents in Claude Code" (April 7, 2026) names five kinds of work that benefit clearly from delegation to subagents, which are isolated Claude instances with their own context windows. The five are research-heavy tasks, multiple independent tasks, work that needs a fresh perspective, verification before committing, and pipeline workflows. For each one, the guide gives a signal to watch for and a benefit.